For building and deploying on Val Town, the Claude marketplace offers a single plugin that combines an MCP server with skills. The server is the Val Town MCP server, and the skills are what the listing calls "platform skills", meaning skills about the Val Town platform. This package appears among the marketplace's plugins under the same name as the platform it serves: Val Town.